# Architecture Decision Record: Summarizing Trail Condition Reports

**Status.** Accepted.

**Context.** A hiking club collects volunteers' trail reports as files. An agent on Claude Managed Agents (beta) must read them and produce a regional summary. An ordinary week brings a handful of long reports, and the end-of-season review covers hundreds.

**Decision.** We use a multiagent session, in which a coordinator agent delegates to subagents, instead of one long single-threaded loop. The roster of subagents is the agent itself, and dynamic workflows are enabled (Python SDK):

```python
agent = client.beta.agents.create(
    name="Trail report summarizer",
    model="claude-opus-5-6",
    system="Summarize trail reports. Delegate independent reports to copies of yourself, one self-contained task per copy, then combine the results. When dozens of reports must be read, start a workflow run.",
    tools=[{"type": "agent_toolset_20260401",
            "default_config": {"permission_policy": {"type": "auto"}}}],
    multiagent={"type": "multiagent_20261001",
                "subagents": {"type": "enabled",
                              "predefined_agents": [{"type": "self"}]},
                "workflows": {"type": "enabled"}},
)
```

**Reasons.**

- The reports are independent pieces. Many files to process followed by a summary is the shape that multiagent sessions suit, as is any single piece whose reading would fill the context.
- Delegated pieces run in parallel in the same container, each with a fresh context window.
- The coordinator sees only what each subagent reports, which keeps its context small.
- An agent that delegates independent pieces should have workflows too, plus a `system` line saying when to start a run. For the seasonal review, a run copes with hundreds of documents better than a roster does.

**Consequences.** Request headers stay as they are. The SDK supplies `managed-agents-2026-04-01` on `client.beta.agents.*` and `client.beta.sessions.*` calls, and no multiagent-specific header is required.